**The `date` check**

`date` is the parameterless validation kind in clinical-note-extract, Anthropic's clinical note extraction skill in the anthropics/healthcare repository. It confirms that the extracted `value` parses as a date at the precision the note gave. The skill's guidance is to capture dates at that same precision, so a note saying "June 2020" yields `"2020-06"`, and never to invent a day. A date field is declared this way:

```json
"test_date":   { "desc": "date the PFTs were performed", "check": {"kind": "date"} }
```